An Enterprise organization that wants the same model restrictions wherever members run Claude Code can't get that from `managed-settings.json`. Model rules placed there, including `availableModels`, cover local terminal and IDE sessions but leave out cloud sessions and Claude Code in Claude Desktop. The organization-level and role-level model controls in Organization settings > Models reach the terminal, cloud sessions, and desktop (CLI version 2.1.199 or later). For uniform behavior, Anthropic's recommendation is to rely solely on those controls, known as model access settings.